**Code review: async tool results in a Rust agent**

The change under review adds async tools to an agent built on the Claude Rust SDK. Async tools let the application answer a slow Messages API tool call right away with a `tool_result` whose `status` is running, then send the final result later. The author's setup has three parts.

The client, with 10 retries:

```rust
anthropic::ClientBuilder::from_env().max_retries(10).build()?
```

The wait tool, which Claude calls when it has nothing to do or say until a result arrives:

```rust
.add_tool(WaitTool20261101::new().max_wait_seconds(600))
```

The first answer to a slow call, with the message text elided:

```rust
call.result("...").status(ToolResultBlockParamStatus::Running)
```

**Comment 1, approved.** All three parts match the way the Rust SDK expresses async tools: the retry count on the builder, the wait tool added through `.add_tool(...)`, and the running state set on a result that starts from `call.result("...")`.

**Comment 2, change requested.** The pull request description proposes starting some results from `error_result()` and then attaching a `status`. That combination isn't valid. In the Rust SDK, `error_result()` sets `is_error`, and a `tool_result` block isn't allowed to hold `is_error` and `status` together. Any result that carries a `status` should be built as `call.result("...").status(...)`.

**Comment 3, note for the team's other services.** The restriction belongs to the `tool_result` block, so it reaches beyond Rust. Whenever a helper in any Claude SDK adds `is_error` automatically, a block that needs `status` has to be assembled by hand, leaving that helper out.